**Making room for more tables in a Skill**

More tables may be added to a database-focused Skill over time, which is a reason to place the table schema in its own reference file. The developer does not have to restructure by hand. Telling Claude A, the authoring instance of Claude, to move the schema into a separate reference file, and mentioning the expected growth, gets the content reorganized. This is the step of improving an Agent Skill's information architecture.